A beekeeping club's app has an agent that turns members' hive-inspection notes into care plans. In autumn, a member asks why the spring plan recommended splitting a colony, and the developer assumes that a conversation from months ago must have expired.

If the agent runs on Claude Managed Agents, a beta feature, the record is still there unless someone removed it. Sessions are stateful resources, so a session's transcript persists until you delete it. A Developer or Admin can find the spring run on the Sessions page of the Claude Console (`platform.claude.com/sessions`) and read the transcript in the session viewer. Keeping or removing old transcripts is your decision, carried out by deleting them.

Managed Agents is also not eligible for ZDR (zero data retention). The single exception is self-hosted Managed Agents under Legacy ZDR.